**Notes that stay with the Slack channel they came from**

Ravi manages marketing and works with Claude in several public Slack channels. He once told Claude in the product-launch channel that weekly updates should be bullet lists, and was puzzled when Claude did not recall this in the events channel.

The Claude Code 2.1.268 release notes (September 10, 2026) reported this change to Claude Tag, which brings Claude into Slack. Memory in public channels became per channel: each channel keeps its own notes, and Claude no longer recalls notes it saved in other public channels. Workspace notes stayed shared.

For Ravi, a preference saved as a note in one public channel stays with that channel. If he wants the events channel to have it, he tells Claude there as well. Anything held in workspace notes remains shared across the workspace.